**The `slash_commands` field (Claude Agent SDK)**

`slash_commands` is a field of the `system/init` message in the Claude Agent SDK, and it lists the commands available in the session. The list mixes built-in commands, bundled skills, your user-invocable skills, and files from `.claude/commands/`. Because the SDK dispatches commands that work without an interactive terminal, terminal-dependent ones such as `/theme` and `/terminal-setup` are absent. Sessions with MCP servers configured can also expose MCP prompts as commands.

```text
Available commands: ["clear", "compact", "context", "usage", "code-review", "verify", "security-check", ...]
```